**Who decides whether a reported bug is real?**

A finding from a delegated reviewer is not accepted as it arrives. In the Claude Managed Agents (beta) engineering example with specialist agents, several read-only reviewer threads examine one change independently, so their findings are de-duplicated first and then checked one by one against the code. A test writer works separately from a self-contained brief. The agent that does the merging and checking is the same one that wrote the change, and it also makes the fix and produces the summary. That agent is the lead, the coordinator named "Engineering lead".